**Design note: from a notebook scanner to tickets in a tracker**

*Context.* We are extending the vulnerability detection agent from the Claude Cookbook tutorial of April 22, 2026, which is written with the Claude Agent SDK for Python and runs `claude-opus-4-7`. It builds a threat model in a multi-turn `ClaudeSDKClient` session, then uses one-shot `query()` calls to find bugs, triage them and emit a report. We are authorized to assess the target code, which any real target requires.

*Parallelism.* The threat model enumerates the program's entry points, so it supplies the unit of work. Following the tutorial's suggestion for real repositories, each entry point gets its own `query()` call, and `asyncio.gather` runs the set.

*Output.* The report step is a toolless `query()` that returns a `findings` array. Every finding has six required keys:

```json
{
  "id": "F-01",
  "category": "Heap buffer overflow",
  "severity": "critical",
  "file": "canary.c",
  "description": "...",
  "recommendation": "..."
}
```

`severity` must be `critical`, `high`, `medium` or `low`; the other five may be null. Delivery to the tracker happens in three steps, in this order: check the JSON against the report schema with `jsonschema`, translate it into SARIF or the tracker's own ticket schema, and POST the result. A validation failure triggers a retry of the report step.

*Alternative considered.* Claude Code Security is Anthropic's hosted, managed product, and it runs the same find-and-triage capability as this do-it-yourself pipeline. We chose the SDK because we want to write the report schema and the ticket mapping in our own code.